**The `image` block with a Files API source**

An `image` content block in the Claude Messages API can point to a picture that was uploaded earlier through the Files API. The block's `type` is `image`, and its nested `source` object contains `"type": "file"` along with `file_id`, the `id` from the upload response. Images are supported on all current Claude models.

```json
{
  "type": "image",
  "source": {
    "type": "file",
    "file_id": "file_011CPMxVD3fHLUhvTqtsQA5w"
  }
}
```